The Usage, Cost and Rate Limits tabs were released on June 27, 2024, according to the evaluation answers in the Claude Cookbook guide "Retrieval augmented generation" (July 2, 2024). Together they showed API usage, billing details and rate limits. At that time, the place to view rate limits was the Rate Limits tab of Anthropic's Developer Console. An answer naming the "Plans and Billing section" for that purpose was graded incorrect in the guide's evaluation.